**My research agent delegates to a subagent that writes for a long time. How can users watch that writing appear in Managed Agents?**

Open the subagent's own thread stream with live previews turned on:

```
GET /v1/sessions/{sid}/threads/{tid}/stream?event_deltas[]=agent.message
```

In Claude Managed Agents, previews are thread-scoped. A child thread's `event_start` and `event_delta` events are delivered on that child's stream and are never cross-posted to the session-level stream, whose previews stay limited to the primary thread. Waiting on the session stream for the subagent's partial text won't work.

If you keep the session stream open alongside it, run a separate accumulator (the code that buffers deltas and swaps in the final message) for each connection. Thread endpoints also require the managed-agents beta header.